`private_key_jwt` (RFC 7523) is the client authentication method that Claude Platform OAuth (beta) adapts. In this variation, the client assertion, a JWT that proves the app's identity, is issued and signed by the developer's identity provider instead of by the app. On receiving it, `auth.claude.com` verifies the assertion against the keys registered for that issuer and against the OAuth app's settings.